**The Retriever class as coordinator**

`Retriever` is the coordinating Python class in the multi-search retrieval-augmented generation (RAG) pipeline of Claude Academy's "Claude with Amazon Bedrock" course. It does four things in order. It receives the user's question. It forwards that question to both the `VectorIndex` (semantic search with embeddings) and the `BM25Index` (lexical search). It collects the results that each system returns. Finally, it merges those results using a ranking algorithm.